So that all participants in a Zoom immersive-mode meeting apply the host's layout, each one redraws the video feeds from a list that the host sends. The entries use short keys that map onto `zoomSdk.drawParticipant` parameters: `uuid` becomes `participantUUID`, `w` becomes `width`, `h` becomes `height`, and `x` and `y` pass straight through. In the Zoom plugin's Socket.io sample, the host sends this list with `socket.emit` under the event name `layout-change`, and participants receive it like this:

```javascript
socket.on('layout-change', async (layout) => {
  for (const p of layout.participants) {
    await zoomSdk.drawParticipant({
      participantUUID: p.uuid,
      x: p.x, y: p.y, width: p.w, height: p.h, zIndex: 1
    });
  }
});
```